`Anthropic-Beta` and `Anthropic-Version` both show up in the example debug trace of `ant --debug beta:agents list`, although that command line names neither header. The `ant` CLI for the Claude API supplies them itself. For the beta header, this follows from the `beta:` prefix: commands in that namespace send the appropriate value automatically, and `--beta <header>` is only for overriding the default.

```text
Anthropic-Beta: managed-agents-2026-04-01
Anthropic-Version: 2026-10-21
```